A QA tester files a bug against a Windows meeting app: the call that starts captions reports success, yet the app's "captions on" indicator is still off when she checks it on the next line.

If the app follows the live transcription example for the Windows Video SDK in the partner-built Zoom plugin (Anthropic's knowledge-work-plugins repository), this is how the code is written. Its `TranscriptionManager` class leaves the `m_isTranscribing` flag, which `IsTranscribing()` returns, untouched when `startLiveTranscription()` succeeds. The flag turns true only when the status callback reports a start:

```cpp
case ZoomVideoSDKLiveTranscription_Status_Start:
    std::cout << "Transcription started" << std::endl;
    m_isTranscribing = true;
    break;
```

It goes back to false on `ZoomVideoSDKLiveTranscription_Status_Stop` or after a successful `stopLiveTranscription()`. The example also handles `ZoomVideoSDKLiveTranscription_Status_Connecting`, printing "Transcription connecting..." without changing the flag. The tester should check the indicator after the start status arrives.